# Code review: a Claude Desktop bootstrap response

A bootstrap server returns per-user configuration to Claude Desktop as JSON. This draft response came up for review:

```json
{
  "$schemaVersion": 1,
  "inferenceProvider": "gateway",
  "inferenceModels": ["claude-opus-5", "claude-sonnet-5"],
  "isLocalDevMcpEnabled": ["true"],
  "managedMcpServers": null,
  "expiresAt": 1778700000
}
```

**`$schemaVersion`: correct.** This optional integer names the wire format. `1` is the flat format (bootstrap-config-v1), which matches the top-level keys here. `2` is the nested format (bootstrap-config-v2), the one that the app's own JSON export writes. Without the field, the client infers 2 if any cluster key is present and 1 otherwise.

**`isLocalDevMcpEnabled`: needs a fix.** The template wrapped the value in an array, which is the wrong type. Claude Desktop can substitute a restrictive value for an invalid one, and an invalid `isLocalDevMcpEnabled` counts as `false`.

**`managedMcpServers`: unset, not invalid.** A `null` or an empty string counts as unset. An invalid list would behave differently: the key would be set but unusable, which keeps the tools of plugins' servers blocked. Each key's behavior is recorded in its `x-whenUnreadable` annotation in the response schema. `{"applies": <value>}` means that the app applies that value, `{"unusable": true}` means set but unusable, and a key with no annotation is treated as unset.

**`expiresAt`: correct, in seconds.** The field is the Unix epoch time after which the client should re-fetch. Numbers of 10¹² or more are read as milliseconds and smaller ones as seconds, so `1778700000` and `1778700000000` describe the same moment. Dropping the optional field gives a 1-hour cache.